Phase 3 (Scale and Monitor) of a Claude rollout reaches the remaining departments and shifts from launch mode to an operating rhythm. Admins roll workshops out to those departments, establish a monthly champion check-in and a quarterly governance review, and stand up or formalize an AI Enablement CoE to own the skill library and advanced capabilities. Measurement moves from activity (WAU, sessions) to outcomes (time saved, use-case ROI), reported quarterly. Champions curate each quarter by promoting winning skills to plugins, archiving stale ones and merging duplicates. They also onboard replacement champions and build plugins and skills enablement into new-hire onboarding.